A slow tool shouldn't hold up the answer to another call, and a brief API failure shouldn't lose a finished result. A TypeScript client for Claude Managed Agents (beta) can get both properties from one pattern, which handles open calls concurrently and repeats a failed `sessions.events.send` request after a pause:

```typescript
console.log(`Send failed, retrying in 10 seconds: ${error}`);
await sleep(10_000, undefined, { signal });
```

That pattern is the reference custom tool loop. Not every failure is retried: 401 and 403 errors are thrown, and refusals that a retry can't change are dropped.